**`list` versus `retrieveMetadata` in Claude's Files API: which one when? (TypeScript)**

Decide by whether you already hold a file ID. To go through the files you have stored, use `client.files.list()`. To look up one file whose ID you know, use `client.files.retrieveMetadata(fileId)`. Both expose `filename` and `size_bytes`, so either gives you a name and a size.

```typescript
// Going through stored files
for await (const f of client.files.list()) {
  console.log(f.filename, f.size_bytes);
}

// One known file
const meta = await client.files.retrieveMetadata("file_011CNha8iCJcU1wXNR6q4V8w");
console.log(meta.filename, meta.size_bytes);
```

`client` is an `Anthropic` instance from `@anthropic-ai/sdk`, version 0.119.0 or later, and neither call needs a beta header. Amazon Bedrock and Google Vertex AI don't offer the Files API.